To limit which paths on a service Claude can call with a Claude Tag Bundle credential, send path prefixes; without them, all paths are covered. All HTTP methods are available to Claude with the credential. Creating one through the Claude Tag API (beta, for Claude Enterprise organizations only) takes three inputs: a name, the hosts of the service, and the secret, which goes inside an object named `auth` (`Auth` for C# and Go).